Saving Claude's full streamed reply to a file, for instance, requires the complete response in one value. In the Claude API Go SDK that value is built event by event: declare an empty message, then feed it the current event on each pass through the stream loop.

```go
message := anthropic.Message{}
for stream.Next() {
    if err := message.Accumulate(stream.Current()); err != nil {
        log.Fatal(err)
    }
}
if err := stream.Err(); err != nil {
    log.Fatal(err)
}
```

The finished response is then in `message.Content`. This use of `message.Accumulate(stream.Current())` replaces `GetFinalMessage()`, which the Go stream does not have.